To set up the folders for a new skill in a Claude Code plugin, an author needs a directory under `skills/` with subdirectories for reference documentation, working examples and utility scripts. A single command builds that layout once the skill's own name is substituted for `skill-name`:

```bash
mkdir -p skills/skill-name/{references,examples,scripts}
```

This is the command that plugin-dev's skill-development skill gives for the third of its eight workflow steps.